**Q: I switched Claude Desktop on Ubuntu from offline back to standard, and I figured automatic upgrades would resume by themselves. They haven't. Why?**

The offline package turned off unattended upgrades for Claude Desktop, and you have to turn them back on after switching to the standard package.

1. If you set `CLAUDE_DESKTOP_ADD_REPO` in `/etc/default/claude-desktop`, remove that line.
2. Delete the repository entry that you added, and let the package write its own entry and the unattended-upgrades setting:

   ```bash
   sudo rm -f /etc/apt/sources.list.d/claude-desktop.list /etc/apt/sources.list.d/claude-desktop.sources /etc/apt/sources.list.d/claude-desktop-updates.sources && sudo dpkg-reconfigure claude-desktop
   ```

3. Confirm that `/etc/apt/apt.conf.d/50claude-desktop` exists.